Examples of Anthropic's own complex internal prompts inspired one customer to structure its instructions to Claude more effectively. That customer was Coinbase, and the exchange took place during several collaborative sessions held before its conversational AI system was released. As Anthropic's case study describes it, Coinbase explained its system architecture and showed the prompts in its AI chain, then refined its implementation using the feedback, best practices, and Claude prompt optimization tips that Anthropic offered.